Reviewing a junior colleague's pull request, Hana noticed that the function for changing an automated identity's membership in a Claude workspace had its HTTP method marked "to be confirmed." She maintains internal tools for a travel agency and wanted the correct verb before merging.

The answer is POST. In the Claude API's beta organization API, Update Service Account Workspace Member is defined as:

```
POST /v1/organizations/workspaces/{workspace_id}/service_accounts/{service_account_id}
```

Create Service Account Workspace Member also uses POST, so the path tells the two apart: Create ends at `/service_accounts`, while Update adds `{service_account_id}` to name the member being changed. Hana also checked how the function authenticates. The Update endpoint requires an OAuth access token with the `org:admin` scope, obtained from `ant auth login --scope org:admin` or a workload identity federation rule, and it does not accept Admin API keys.